A support lead at a project-tracking company has written a troubleshooting guide for customers who link the product to Claude. While testing the setup screens inside Claude, she notices a link to help documentation and asks her engineers to point it at her guide so that customers who get stuck land on the right page.

The engineers can't make that change. Her company's MCP server is listed in the Connectors Directory, Claude's catalog of MCP servers (connectors), and the help-docs link displayed in the in-product connector setup flow isn't customizable by partners who list there. Her launch plan therefore shouldn't count on that link leading to the company's own guide, and she'll need to share the guide with customers some other way, such as on the company's own site.